BlueConic is a plugin in the Claude marketplace on claude.com. It connects Claude to a user's BlueConic CDP so that the data in that user's BlueConic tenant can be explored from Claude. The exploration happens through MCP tools, and those tools are generated dynamically. The listing states its purpose in one sentence: "Connect Claude to your BlueConic CDP and explore tenant data through dynamically generated MCP tools."